**The `StructuredOutput` tool call (Claude Agent SDK)**

`StructuredOutput` is the name of the tool call that carries structured output, the agent's typed JSON response, in a Claude Agent SDK stream with partial messages enabled. Because the JSON travels as that call's tool input, it shows up as `input_json_delta` chunks, which are unvalidated. The validated version appears only in the final `ResultMessage.structured_output`. A tool call's name comes with its `content_block_start` event, as this Python check shows:

```python
from claude_agent_sdk.types import StreamEvent


def starts_structured_output(message):
    if not isinstance(message, StreamEvent):
        return False
    event = message.event
    if event.get("type") != "content_block_start":
        return False
    block = event.get("content_block", {})
    return block.get("type") == "tool_use" and block.get("name") == "StructuredOutput"
```